A `compaction` block that arrives with `content: null` in a Claude Messages API response holds no summary of the conversation. One known cause is tool definitions: when the request contains `tools`, the requested model sometimes makes a tool call in the middle of the internal summarizing step, so no summary text gets written. It happens only occasionally, and it is a current limitation of threshold compaction, the beta feature that summarizes older context automatically after input tokens reach a set trigger.